**Workspaces, service accounts, and federation settings as code**

Workspaces, service accounts, and the issuers and rules of Workload Identity Federation are organization resources on the Claude Platform, and each can be managed as code. Changes to them then pass through review, plan, and apply steps like other infrastructure. Coverage for these organization resources comes from the Anthropic Terraform provider, which Anthropic announced as a beta in the Claude changelog on Dec 3, 2026.